A mobile developer started a Claude Code session in her app's repository and brought in a shared library folder with `/add-dir`. The next morning she opened a terminal in the library folder, tried to pick up the conversation, and could not find it. She has since kept a note of where each session began.

Claude Code 2.1.118 (April 23, 2026) made that note unnecessary for this case. The `--continue` and `--resume` flags began to find sessions that had added the current directory via `/add-dir`.

On 2.1.118 or later she can stay in the library folder and run either command:

```bash
claude --continue
claude --resume
```

The condition is that the session added this directory through `/add-dir`.